**Decision guide: where the Zoom plugin answers a Scribe question**

The Zoom plugin is a partner-built Claude plugin in Anthropic's knowledge-work-plugins GitHub repository. Its material on Scribe, the focus of Zoom's current AI Services API, is divided among several files, and the kind of question determines which one applies.

**Which endpoints exist, and what are they called?** Open `skills/rest-api/references/ai-services.md`. This "Zoom AI Services API" file is the plugin's authoritative endpoint inventory for AI Services / Scribe, mirroring the official OpenAPI document that Zoom API Hub provides for the product area. Its stated use is endpoint discovery and inventory.

**How should the workflow run, or how do webhooks fit in?** Turn to the `scribe` skill. The reference file assigns workflow and webhook guidance to that skill.

**Which mode should the integration use?** Mode-selection guidance also belongs to the `scribe` skill. The inventory supplies the endpoints involved: `POST /aiservices/scribe/transcribe` (operation ID `createFastAsr`) is the synchronous Scribe endpoint, and the five remaining Scribe operations, all under `/aiservices/scribe/jobs`, work with batch jobs.

**How are requests authenticated?** The inventory links to `authentication.md` for authentication details. It also notes a difference that matters to anyone who has worked with other Zoom APIs: most Zoom REST API product areas follow standard OAuth-centric paths, whereas AI Services uses a Build-platform JWT.